"Your own CA" in a Claude Enterprise MCP tunnel means that you create the certificate authority (CA) yourself and its key is held in the deployment. It fits either of two situations: the deployment can't have a setup token, or it can't have access to `api.anthropic.com`. The option has one exception. A deployment in that position that also must not hold the CA key uses "your own server certificate", where you create a dedicated CA and take on issuing and renewing the server certificate for the proxy, `mcp-proxy`.